A vice president of supply chain hopes that automating the response to a vendor's defect will get a replacement vendor approved and shipping sooner, and he is about to promise this to his board.

The `supplier-escape-to-alternate-source` chain in the Claude for Manufacturing plugin states plainly that it does not move requalification lead time. Qualifying an alternate supplier takes as long as sample parts, first article inspection and PPAP (the production part approval process) take, which the skill puts at weeks to months. What the chain compresses is the dead time before anyone starts sourcing. Quality and purchasing live in different systems and departments, so according to the skill a quality finding essentially never starts a sourcing action automatically today. The chain supplies that handoff, and the value is in starting early.